**Public file hosts for marketplace pinning**

The public file hosts are domains that Claude Desktop on 3P treats as public, along with their subdomains, when it decides whether a plugin marketplace needs a pin (a fixed version) to install automatically. They are `githubusercontent.com`, `github.io`, `gitlab.io`, `bitbucket.io`, `codeberg.page`, `jsdelivr.net`, `unpkg.com`, `pages.dev`, `workers.dev`, `r2.dev`, `netlify.app`, `vercel.app`, `web.app`, `firebaseapp.com`, `cloudfront.net`, `digitaloceanspaces.com`, `amazonaws.com`, `amazonaws.com.cn`, `googleapis.com`, and `core.windows.net`.